On an `assistant` message, `files` can be populated in a Get chat messages response from the Claude Compliance API. The array is mainly where a user's attachments to a Claude Enterprise chat are listed, but it has a second use: files that Claude gave the user from a session in the cloud can appear there too. An entry in `files` is therefore not proof that a person uploaded it, and the message's `role` is worth reading alongside it.